The Coupler.io MCP (Model Context Protocol) is credited in Coupler.io's Claude marketplace listing with enabling Claude to handle large datasets without limits. Under the feature name "Analyze big data with AI," the listing says users get complete insights without context window restrictions, a context window being the amount of content a model can take in at once. This is the listing's claim, and it names no specific Claude model version or dataset size.